# True or false: six statements about Claude Platform OAuth

These statements cover Claude Platform OAuth in beta, which might not be suitable for production use. A billing connection is one approved with the `billing:attribution` scope.

**1. Registering `https://*.example.com/callback` covers every subdomain.**
False. A `redirect_uri` has to match a registered URI exactly, with no wildcards or prefixes. The sole exception is an asterisk as the port of a local-development URI: `http://localhost:*/callback` matches any port.

**2. An app can register a dozen redirect URIs.**
False. The limit is 10 per app.

**3. `http://127.0.0.1:8080/callback` is an acceptable redirect URI.**
True. Local-development URIs on `localhost`, `127.0.0.1`, or `[::1]` may use HTTP. All others need HTTPS, and no redirect URI may contain a fragment. If a request names an unregistered URI, `auth.claude.com` sends no error to it and does not redirect the browser.

**4. A lost `connection_id` can be read from the next refresh response.**
False. For a billing connection, only the `authorization_code` grant returns this ID, which looks like `ocon_01HV9Z`.

**5. Resending a replaced refresh token a minute later can cost the app its working access token.**
True. A refresh token that a refresh replaced, sent again more than 30 seconds afterward, revokes every token of that billing connection, the current access token among them.

**6. An empty `revoked_connection_ids` list means the connection was already ended.**
False. The revocation endpoint answers HTTP 200 and lists the connections it ended. An earlier ending is one of the reasons for an empty list. The token or ID may also be unknown or belong to another app, or the request may have ended a token but no connection. The response does not distinguish these cases.